# What Signing a Member Out of Claude Ends

The Claude Admin API has an endpoint, Sign Out User, that makes one member of an organization sign in to Claude again while leaving their membership in place. It is called as `POST /v1/organizations/users/{user_id}/sign_out`, and its only path parameter is `user_id`, a string holding the ID of the User.

Sign-out is in beta for Claude Enterprise organizations. An organization in which the beta has not been enabled receives a `400` response whose `error_code` is `organization_not_enrolled_in_beta`, with a message that names the beta value the endpoint requires.

The call has two effects, and they differ in reach.

**Sessions and trusted devices: everywhere.** The member's sign-in sessions end and their trusted devices are removed wherever they use Claude. Someone who also belongs to a second organization, or who has an individual plan, is signed out of those too. The effect is not confined to the organization that sent the request.

**OAuth tokens: this organization only.** Apps such as Claude Code hold OAuth tokens issued to the member. Sign Out User ends the tokens that were issued for the calling organization, so those apps must sign in again. Tokens that were not issued for that organization are left alone.

The timing for tokens carries a caveat. A token almost always stops working at once, but it can take up to an hour. If a member's Claude Code installation keeps working for some minutes after the request, the sign-out has not necessarily failed, and an administrator who needs to be sure that a token is dead should allow the full hour.